A public library's reading-recommendation agent needs a very particular look back at its history. The developer wants it to run when the summer program ends, read only the children's-desk conversations, and use prompts the librarians helped write.

The built-in Dreams feature of Claude Managed Agents (research preview, Claude API) takes a memory store and past sessions, a supported model and optional `instructions`, and produces a reorganized store. When that offers too little control, a developer can build a custom dream instead, with prompts and models of their own choosing. The developer then decides when it runs, which transcripts it reads and what it does with them.

The Claude Cookbook recipe "Dreaming with a dynamic workflow" shows how to build one: https://platform.claude.com/cookbook/managed-agents-cma-dreaming-with-a-dynamic-workflow